**What's the point of `SystemPromptCustom` in the Python Agent SDK when I can already pass a string as `system_prompt`?**

The two are equivalent, except that the object form can also carry `snapshot`. Setting `snapshot` to `False` rebuilds the system prompt on every request instead of reusing the one that the session recorded on its first request. `SystemPromptCustom` requires `type` set to `"custom"` and a `prompt` holding your text, and it needs `claude-agent-sdk` v0.2.153 or later.

```python
from claude_agent_sdk import ClaudeAgentOptions

options = ClaudeAgentOptions(
    system_prompt={
        "type": "custom",
        "prompt": "You are an expert Python developer",
        "snapshot": False,
    },
)
```

It won't help with very long prompts. The `prompt` value reaches the Claude Code CLI as a command-line argument, so operating system command-line length limits still apply.